Sorting out which Claude Enterprise groups the Admin API may modify starts with listing them and checking `source_type`. A value of `direct` means the group is editable, while `scim` means the identity provider owns it and it can only be read. Both kinds come back from `GET /v1/organizations/rbac_groups`, which a key with `read:rbac_groups` can call. In the Python SDK, the method sits under the `beta` namespace as `client.beta.organization.rbac_groups.list`:

```python
client = anthropic.Anthropic()

groups = client.beta.organization.rbac_groups.list(limit=20)

for group in groups:
    if group.source_type == "direct":
        print(f"{group.id}: {group.name}")
```